`github_token_import` (object name `GitHubTokenImport`) is the Claude Compliance API activity for a user's attempt to import a personal GitHub access token for use with Claude Code. It is listed by `GET /v1/compliance/activities`. Because it records an attempt, the import did not necessarily succeed: the required `result` field gives the outcome, which is imported, rejected or failed. A second required field, the string `source`, states how the token was imported.

```
GET /v1/compliance/activities?activity_types[]=github_token_import
```